Threshold compaction is the automatic form of compaction on Claude Platform, available in beta. Compaction means replacing older conversation content with a summary. A developer who uses threshold compaction in the Messages API sets a token threshold on ordinary requests. Once the conversation reaches that threshold, the API summarizes the older context partway through the request that is being processed.